A volunteer named Ruth coordinates the newsletter for a neighborhood library group. One reader wrote back that the pale gray text was hard to make out, another said the email looked broken on a phone set to a dark theme, and a third, who uses a screen reader, found the sections announced in a confusing sequence.

The accessible-email-template skill, part of the Email Template Design – Automations.app plugin in the Claude marketplace, is meant for improving email template accessibility. Its listing names six areas: logical reading order, headings, alt text, contrast, dark mode and usable links and buttons. Contrast covers the pale text, dark mode covers the phone complaint, and reading order together with headings covers the screen reader problem. Ruth can add the plugin to Claude and apply this skill to the library's template.